**Claude sent back a tool call. Do I need my own JSON parsing to read the arguments in Java?**

You don't. With the beta Messages classes of the Anthropic Java SDK, each tool call arrives as a `BetaToolUseBlock`, and `input(Class<T>)` converts its JSON parameters into an instance of the class that defines the tool. A dispatcher checks `name()` first, rejects anything unrecognized, and guards against a null result before running the tool:

```java
private static Object callTool(BetaToolUseBlock toolUseBlock) {
    if (!"get_weather".equals(toolUseBlock.name())) {
        throw new IllegalArgumentException("Unknown tool: " + toolUseBlock.name());
    }

    GetWeather tool = toolUseBlock.input(GetWeather.class);
    return tool != null ? tool.execute() : new Weather("unknown");
}
```

Here `GetWeather` is your tool class with an `execute()` method, `Weather` is your result class, and `get_weather` is the name the SDK derived from the tool class.